Timing code is instrumentation added to a Claude API project to measure how long calls and tasks take. When it is added for latency profiling, it belongs in the runner of the project's eval, the test suite that checks answer quality. Where the application has no logging of its own, the timing code can go behind a flag in the application.